A late result reuses the `tool_use_id` of the call that it belongs to. With async tools on the Messages API, such a block is no longer adjacent to its call: a running answer (`status: "running"`) and a call to the `wait` tool can come in between. For a `run_tests` call with the ID `toolu_01`, the last `user` message, sent after the `wait` call, includes:

```json
{ "type": "tool_result", "tool_use_id": "toolu_01", "content": "227 passed, 1 failed: test_login" }
```

Requests with late results need Claude Opus 4.8 or a newer model, and older models return a 400 error.